**Q: The sandbox runtime already blocks `.mcp.json` and `.claude/commands`. Is there anything left for me to deny, or can a sandboxed Claude Code session not affect later ones?**

It can affect later ones, so there is more to deny. The built-in blocks in the sandbox runtime (`@anthropic-ai/sandbox-runtime`, a beta research preview) cover the highest-risk writes, but the write access you grant still takes in other paths that Claude Code loads configuration from. A session able to write there can leave behind hooks, permission rules, or MCP servers, and those run unsandboxed the next time you launch Claude Code. Add those configuration paths to `denyWrite`, which takes precedence over `allowWrite`.